Anthropic's general rule of thumb for Claude Code sessions, given in its April 15, 2026 session management guide, is to start a new session when starting a new task. The 1M context window makes longer tasks, such as building a full-stack app from scratch, more reliable, but context rot (performance degrading as context grows) may still occur. Related tasks that still need some of the context can be an exception. Writing documentation for a feature just implemented is the guide's example: in a new session Claude would have to reread the files, which is slower and more expensive.